Six minutes is the time shown for the quiz that closes one of Claude Academy's courses. The course is "AI Fluency for students", and the item labeled "6 min" is its course quiz, the final assessment of 8 questions. A student with a short gap between classes can weigh that listed duration when choosing whether to start the quiz.